Two environment variables carry a tunnel's details in the quickstart for MCP tunnels, a Claude Platform research preview: `TUNNEL_DOMAIN` and `TUNNEL_TOKEN`. On Windows they are set in PowerShell once `mcp-tunnel/config` and `mcp-tunnel/data` exist:

```powershell
New-Item -ItemType Directory -Force -Path mcp-tunnel/config, mcp-tunnel/data | Out-Null
Set-Location mcp-tunnel
$env:TUNNEL_DOMAIN = "YOUR_TUNNEL_DOMAIN_HERE"
$env:TUNNEL_TOKEN  = "eyJ..."
```

To find the real values, open the tunnel in the Claude Console. A domain such as `abcd1234.tunnel.anthropic.com` and a token hidden behind an eye icon appear as **Domain** and **Token** under **Connection**.